# How to move from Codex, Gemini CLI, or Cursor to Claude Code

The `/import` command in Claude Code copies configuration that already exists on your machine for OpenAI Codex, Google Gemini CLI, or Cursor. It covers instruction files, MCP servers, commands, subagents, and skills.

1. **Confirm that the command is available.** `/import` does not work on Amazon Bedrock, Google Cloud's Agent Platform, Microsoft Foundry, or Claude Platform on AWS. It is also unavailable through a Claude apps gateway and when feature-flag fetching is turned off. A Cursor import needs Claude Code v2.1.265 or later.

2. **Preview the result.** The `--dry-run` flag shows the import and writes nothing.

   ```
   /import gemini --dry-run
   ```

3. **Run the import.** The tool name is `codex`, `gemini`, or `cursor`. Add `--yes` if you want to skip the interactive picker. In non-interactive mode with `-p`, the command lists what it found and gives you the command that confirms the import.

   ```
   /import gemini --yes
   ```

4. **Create the project guide.** `/init` initializes the project with a `CLAUDE.md` guide. Set `CLAUDE_CODE_NEW_INIT=1` to get an interactive flow that also covers skills, hooks, and personal memory files. Starting with `/init` is another route into the migration: when it finds Codex or Gemini CLI configuration, it offers to carry that over with `/import`.

5. **Refine the instructions.** Run `/memory` to edit your `CLAUDE.md` files. The same command turns auto memory on or off and lets you view auto memory entries.